The verification process in the MCP Server Evaluation Guide, part of Anthropic's mcp-builder skill, takes place after the evaluation questions have been created. The author first examines the XML evaluation file to understand its schema. Next, the author loads each task instruction and attempts to solve it personally, using the MCP server and its tools, in order to identify the correct answer. All correct answers are then accumulated, and any incorrect answers in the file are replaced with them.